# Design Note: Send Only the Changes When Syncing User Profiles to the Claude API

**Context.** Our service keeps customer records and mirrors them to user profiles, the Claude API's records of entities that a platform serves. Edits go through Update User Profile, `POST /v1/user_profiles/{user_profile_id}`.

**Decision.** The sync job sends only the fields that changed. The endpoint is built for this: whatever the request leaves out remains as stored.

**What a request can contain.** The body has four optional parameters, `access_type`, `external_user_details`, `metadata` and `name`. The headers `anthropic-version` and `anthropic-workspace-id` are optional too.

**Replacement fields.** `access_type` (a `UserProfileAccessType` or null) is swapped for the stored value when it appears in the body and is left alone when it doesn't. The job therefore includes it only when the access type really changed.

**Merged field.** `metadata` is combined with the stored map key by key. Suppose the profile holds this:

```json
{ "plan": "team", "trial": "yes", "region": "west" }
```

and the job sends this body:

```json
{ "metadata": { "plan": "pro", "trial": "" } }
```

The stored metadata becomes:

```json
{ "plan": "pro", "region": "west" }
```

`plan` was overwritten because it was provided, `trial` was removed by the empty string, and `region` survived because it wasn't mentioned.

**Consequence.** Dropping a key from our own record doesn't delete it from the profile. The job has to compare old and new keys and send an empty string for each key that was deleted.